Last week, the moderation console for a multiplayer game's chat assistant opened flagged messages without trouble. Today each attempt returns 401, though nobody changed the code. The service runs on Claude Platform.

A 401 from a message read, the Safety Cases API request that reads a flagged message, means the credential is invalid, expired, or revoked. The fix is to get a new one. On Claude Platform the credential in question is an access token for flagged messages, so that is what the game team must obtain again.

They should also look at the environment where the console runs. If `ANTHROPIC_AUTH_TOKEN` still holds an old token, unset it:

```bash
unset ANTHROPIC_AUTH_TOKEN
```

Then the console can send the read with the new access token.